`items` is the list returned by the `anthropic_models` data source of the Anthropic Terraform provider, and each entry describes one model through ten read-only attributes. They are `id` (the unique model identifier), `display_name` (a human-readable name), `line`, `created_at`, `deprecated_at`, `retires_at`, `model_lifecycle`, `max_input_tokens`, `max_tokens` and `capabilities`. A configuration reads these values and cannot set them.

```hcl
data "anthropic_models" "example" {}

output "ids" {
  value = [for m in data.anthropic_models.example.items : m.id]
}
```